**Q: I've seen two different cutoff dates for Claude Sonnet 4.6, August 2025 and January 2026. Which one is the typo?**

Neither is a typo, since they measure different things. August 2025 is the reliable knowledge cutoff for Claude Sonnet 4.6, meaning the date through which the model's knowledge is most extensive and reliable. January 2026 is its training data cutoff. When you are judging how far to trust what Claude Sonnet 4.6 knows without extra context, August 2025 is the relevant date. It is also the one to compare against the knowledge cutoffs of the current lineup, such as October 2026 for Claude Sonnet 5.6.